A community radio station has an agent arrange tomorrow's playlist in desktop scheduling software. It ran on a small display, but on the studio's big monitor the first screen capture comes back with a validation error.

Claude's computer use toolset, like the browser use toolset, is an exception to automatic image resizing. When your application returns a screenshot or zoom image as a `tool_result`, the block that carries a tool's output back to Claude, the API rejects one that exceeds the model's limits rather than shrinking it. Resize every such image in your application so it fits before returning it. The coordinates Claude then gives refer to the smaller image, so scale them back to the screen's dimensions before clicking. In Python:

```python
screen_x = x / sent_width * screen_width
screen_y = y / sent_height * screen_height
```

If the screen size is in screenshot pixels on a HiDPI display, also divide by the display scale factor.